An architecture firm's IT lead is setting up a "help with whatever comes up" Claude agent for the office. He reasons that internet lookups might be handy someday and is inclined to turn them on just in case.

In Claude Managed Agents (beta header `managed-agents-2026-04-01`), the `agent_toolset_20260401` toolset includes `web_fetch` and `web_search`, each switched on or off by an entry in `configs`. They should be enabled only when the job as described needs the web. A general-purpose or open-ended job like this one keeps both off:

```json
{
  "type": "agent_toolset_20260401",
  "default_config": { "permission_policy": { "type": "auto" } },
  "configs": [
    { "name": "web_fetch", "enabled": false },
    { "name": "web_search", "enabled": false }
  ]
}
```

This object goes in the `tools` array of `POST /v1/agents`. He should tell the agent's users how web access is switched on, which is by setting `enabled` to `true`. The `auto` policy shown can pause calls for approval; unwatched runs answer `deny`.